**Pipelines the nextflow-development skill suggests but does not fully support**

The nextflow-development skill in Anthropic's bio-research plugin suggests four nf-core pipelines that carry only "Manual" support: nf-core/chipseq for ChIP-seq, nf-core/methylseq for Bisulfite-Seq, nf-core/smrnaseq for miRNA-Seq and nf-core/ampliseq for Amplicon data. The skill picks them according to a study's library strategy, but all four require manual setup following the nf-core documentation. They differ from nf-core/rnaseq, nf-core/atacseq and nf-core/sarek, which are fully supported with configs, samplesheet generation and documentation.